**Three properties of the quick-pass subset**

The quick-pass subset is the slice of eval tasks on which a Claude API latency sweep first screens its configurations (combinations of model, effort and thinking). It is written into the decision rules before the first comparison, under the rule defining what counts as a difference in seconds. Three properties are required of it: it is stratified, it holds enough tasks for the latency percentile chosen, and the hardest tasks remain in it.